HTTP-based Model Context Protocol (MCP) servers written in Go may log to standard output (stdout). Output written there doesn't interfere with the server's HTTP responses, so it does no harm. The prohibition on writing to stdout belongs to STDIO-based servers, where such output corrupts the JSON-RPC messages and breaks the server. Which logging rule applies to a Go MCP server therefore depends on whether it is HTTP-based or STDIO-based.